**Case study: sizing mixed content for `claude-opus-5-6`**

A developer builds a help tool on the Claude API. Its prompts draw on three kinds of material: English articles, their Spanish translations, and Python snippets. Before assembling prompts, she wants to know how many tokens each piece takes.

Her first idea is `tiktoken`, which is already installed for another project. It is the wrong instrument, because it is OpenAI's tokenizer. For typical text such as the English articles, it would come in roughly 15-20% under Claude's real token usage. The translations and the snippets belong to the two categories where it does worse: on non-English input and on code, the shortfall is much larger. A single adjustment factor could not cover all three kinds of material. A colleague suggests `gpt-tokenizer`, but estimates from that library and similar ones are also wrong for Claude.

She turns to the Claude API's `count_tokens` endpoint and wraps it in a small function with the Anthropic Python SDK:

```python
from anthropic import Anthropic

client = Anthropic()
def count(text: str) -> int:
    return client.messages.count_tokens(
        model="claude-opus-5-6",
        messages=[{"role": "user", "content": text}],
    ).input_tokens

samples = {
    "english": "Restart the router and wait two minutes.",
    "spanish": "Reinicie el router y espere dos minutos.",
    "code": "for item in items:\n    print(item)",
}
for name, text in samples.items():
    print(name, count(text))
```

The `count` helper accepts any string, places it in one user message and returns the integer in `input_tokens`. Prose, translations and code all go through the same path. The model ID inside the function is `claude-opus-5-6` because the tool runs inference on that model and token counts are model-specific.